The `/ip-legal:takedown` skill, part of the ip-legal plugin in Anthropic's claude-for-legal repository, runs in one of three modes chosen by flag:

```
/ip-legal:takedown --send
/ip-legal:takedown --respond
/ip-legal:takedown --counter
```

The first drafts a §512(c)(3) DMCA takedown notice, the second triages a takedown that someone sent you, and the third drafts a §512(g)(3) counter-notice. When the command arrives with no flag, Claude is instructed to ask a single time: "Are we sending a DMCA takedown, triaging one we received, or drafting a counter-notice?"